Elements of a scalar list are left unconstrained in structured outputs schemas generated by the Claude PHP SDK. If a model class holds ingredient names as strings or page numbers as integers, the schema says that the value is an array and nothing about its contents:

```json
{"type":"array"}
```

That is the SDK's mapping for a PHP `array` property whose elements are scalars, such as `string[]` and `int[]`. An `items` schema, which defines the element shape, is added only for arrays of nested `StructuredOutputModel` classes.